**`agent.id`: the value to keep after creating an agent in Ruby**

`agent.id` is the identifier on the object that `client.beta.agents.create` returns in the Anthropic Ruby SDK. It should be stored. Agents in Claude Managed Agents are persistent, which means an agent is created once and then referenced by ID, and every later `client.beta.sessions.create` call passes that ID to say which agent the session uses.

```ruby
stored_agent_id = agent.id  # saved once, at setup

session = client.beta.sessions.create(
  agent: stored_agent_id,
  environment_id: environment.id
)
```